A warehouse dashboard written in Go displays values taken from Claude API responses. Some tiles show `0` or an empty string, and the developer can't tell whether the API really sent that value or sent nothing usable. His workaround, treating every zero as missing, would hide real zeros.

The Anthropic Go SDK answers this with `.Valid()`. Response fields are plain values, and each response struct carries a `JSON` field with metadata per property. Calling `.Valid()` on that metadata returns true when three things hold: the field is present, it isn't `null`, and it unmarshaled successfully. When it returns false, the struct field holds its zero value.

Here `Animal` is an example response struct with `Name`, `Owners` and `Age` fields:

```go
raw := `{"owners": 1, "name": null}`
var res Animal
json.Unmarshal([]byte(raw), &res)

res.JSON.Owners.Valid() // true
res.JSON.Name.Valid()   // false, res.Name is ""
res.JSON.Age.Valid()    // false, res.Age is 0
```